**Q: Why would clean-data-xls add formula columns next to my data instead of just pasting in cleaned values?**

The reason the skill gives is that formulas keep the transformation "transparent and auditable." The clean-data-xls skill in Anthropic's anthropics/financial-services repository prefers formulas over hardcoded cleaned values. Where the cleaned output can be expressed as a formula, it tells Claude to write that formula in an adjacent helper column rather than computing the result in Python and overwriting the original. Its examples are:

```
=TRIM(A2)
=VALUE(SUBSTITUTE(B2,"$",""))
=UPPER(C2)
=DATEVALUE(D2)
```

With this approach the original cell stays as it was, and the formula beside it shows how the cleaned value was produced.